**`client.Beta.Compliance.Review.Notices.List` (Anthropic Go SDK, beta)**

`List` is the only method on the `client.Beta.Compliance.Review.Notices` service. It lists compliance review notices by calling GET /v1/compliance/review/notices. The arguments are a context and an `anthropic.BetaComplianceReviewNoticeListParams` value, and the results are `*pagination.PageCursor[anthropic.BetaComplianceReviewNotice]` and an error. The Go SDK has no method for fetching a notice by its ID.

```go
var params anthropic.BetaComplianceReviewNoticeListParams
page, err := client.Beta.Compliance.Review.Notices.List(ctx, params)
```